**Review comments on a draft runbook for an MCP tunnel rollout in Claude Enterprise**

A platform team drafted the closing steps of its runbook for a Model Context Protocol (MCP) server that Claude reaches through an MCP tunnel. The server's OAuth authorization server (the company's identity provider) is private, so the team routed it through the tunnel too. The draft read:

> 7. The Owner turns on **Tunnel OAuth configuration**, enters the values and clicks **Add**. Sign-in is verified.
> 8. Any laptop is fine for spot checks.
> 9. If something looks wrong, edit the endpoint values.

**On step 7.** Adding the connector saves the settings, and verification comes after it. Add a step in which a tester goes to their own connector settings in claude.ai and connects the connector. Write down the pass condition as well: after the tester signs in and approves access, claude.ai shows the connector as connected.

**On step 8.** The device matters. The browser loads the authorization endpoint itself, and that endpoint can't be under `tunnel.anthropic.com`. Ours is on the corporate network, so the step should require a device that can reach it.

**On step 9.** The **Tunnel OAuth configuration** values are fixed once the Owner adds the connector. Correcting one means removing the connector and adding it again, and after a removal each member has to connect again. Start with diagnosis. When the connector doesn't show as connected after sign-in and approval, note the symptom and find it in the sign-in troubleshooting entries of the Claude Enterprise MCP tunnels documentation.

The revised steps:

> 7. The Owner enters the values and clicks **Add**.
> 8. On a device that reaches the authorization endpoint, a tester connects from their own connector settings, signs in and approves access.
> 9. Connected: sign-in passes. Otherwise: look up the symptom in the sign-in troubleshooting entries.